Filesystem-based memory in Claude Managed Agents, where memory is mounted directly onto a filesystem, came with a report from Anthropic about memory quality. When it announced the public beta, Anthropic said that its latest models at that time saved more comprehensive, well-organized memories with this approach. It also said that those models were more discerning about what to remember for a given task.